The Comparable Companies table is marked critical in Task 5 of Anthropic's initiating-coverage skill. Read from the Excel tab of the same name, it covers 5-10 peer companies plus the target company. Its columns are Ticker, Market Cap, EV/Revenue (LTM and NTM), EV/EBITDA (LTM and NTM), P/E (NTM), Revenue Growth and EBITDA Margin, where EV is enterprise value, LTM is last twelve months and NTM is next twelve months. Claude is told to verify that the statistical summary rows are present: Maximum, 75th Percentile, Median, 25th Percentile and Minimum.